# Code review: a Windows removal script for the Claude Science desktop app

The ticket asks to remove the now-closed Claude Science desktop app from Windows laptops while leaving members' work in place. The proposed script runs without a terminal:

```
claude-science uninstall --purge --yes
```

**Blocking: `--purge` contradicts the ticket.** This flag removes the program and permanently deletes the member's data along with `%LOCALAPPDATA%\ClaudeScience`. It belongs in a removal script only when deleting the member's work is the goal.

**The target changes with the version.** From version 0.1.73, a purge deletes the default data folder (`%USERPROFILE%\.claude-science\`) and all its contents, while a data directory (where the member's work is kept) outside that folder survives. Version 0.1.72 and earlier delete the data directory wherever it is, with no confirmation, and keep the default data folder when the data directory is outside it.

**The flags aren't portable either.**

- Versions before 0.1.73 reject `--yes` and then remove nothing.
- Dropping `--yes` makes 0.1.73 and later ask for a typed `yes`, unless `--quiet` is given. With neither flag and no terminal, those versions exit with code 4 and leave even the program installed.
- Swapping in `--quiet` without `--yes` on 0.1.73 and later keeps the default data folder if the data directory is outside it.

**Requested change:**

```
claude-science uninstall
```

The plain command removes the program and sandbox state, and it keeps the data directory and `%LOCALAPPDATA%\ClaudeScience`. Uninstalling from Windows **Settings** or with the uninstall entry's `QuietUninstallString` has the same result.